**Purple gradient, Inter font, same card layout, again. Is there something short I can paste into the system prompt for Claude Sonnet 5?**

Yes. Users call that generic look "AI slop," and this directive steers Claude Sonnet 5 away from it:

```text
<frontend_aesthetics>
NEVER use generic AI-generated aesthetics like overused font families (Inter, Roboto, Arial, system fonts), cliched color schemes (particularly purple gradients on white or dark backgrounds), predictable layouts and component patterns, and cookie-cutter design that lacks context-specific character. Use unique fonts, cohesive colors and themes, and animations for effects and micro-interactions.
</frontend_aesthetics>
```

The first sentence lists what is off limits: worn-out fonts, cliched color schemes, predictable layouts and components, and cookie-cutter design. The second names what Claude Sonnet 5 should use in their place, which is unique fonts, cohesive colors and themes, and animations for effects and micro-interactions.